An agent in Claude Managed Agents can include the built-in agent toolset while going without web search and web fetch. Tools are turned off one at a time, each by its own entry whose `Enabled` value is false. With the Go SDK, the toolset entry in the `Tools` slice for `client.Beta.Agents.New` looks like this:

```go
OfAgentToolset20260401: &anthropic.BetaManagedAgentsAgentToolset20260401Params{
    Configs: []anthropic.BetaManagedAgentsAgentToolConfigParamsUnion{
        {OfWebFetch: &anthropic.BetaManagedAgentsWebFetchToolConfigParams{Enabled: anthropic.Bool(false)}},
        {OfWebSearch: &anthropic.BetaManagedAgentsWebSearchToolConfigParams{Enabled: anthropic.Bool(false)}},
    },
},
```

The field that gathers those individual entries is `Configs`.